**When the token response and the token itself give different lifetimes, which does a self-hosted Claude Managed Agents server believe? I figured it reads only `expires_in`.**

By default it looks at both and takes the earlier one. The setting is `inference.credentials.exchange.expiry`, used with the `oauth_exchange` credential supplier for a model gateway. It tells the server where to read the lifetime of the token it gets from the OAuth token endpoint.

The default value, `expires_in`, means the earlier of the response's `expires_in` and the token's `exp` claim. The other value, `jwt_exp`, means the `exp` claim alone. To rely on the claim only, set:

```yaml
inference:
  credentials:
    exchange:
      expiry: jwt_exp
```

The environment variable is `CMA_INFERENCE__CREDENTIALS__EXCHANGE__EXPIRY`.